**Q: My impression is that Claude handles ordinary buttons and text fields fine in computer use, and the trouble is the tiny stuff. Does that match what Anthropic sees?**

It does. Anthropic's guide "Best practices for computer and browser use with Claude", dated May 13, 2026 and covering the Claude 4.6 family and Opus 4.7, says click accuracy degrades as targets get smaller. Large and medium elements, such as buttons, input fields and standard menu items, are reliable across all resolutions within what the guide calls the safe zone, so that reliability does depend on resolution.

The challenge lies with small and tiny targets. The guide's examples are checkboxes, system tray icons, dropdown arrows, small toggle switches, and the expand/collapse buttons in tree views.